Scope limits, prompt rules that restrict how much a coding agent may change, don't cancel the ownership sentence on Claude Fable 5.2. That sentence reads "You are the owner and long-term maintainer of this codebase, and its design is up to you." Anthropic tested it with "No drive-by refactors, renames or cleanups" placed earlier in the same prompt, and the model still consolidated duplicated code in more than half of runs. For user-owned code that should change minimally, drop the ownership sentence.